Doing more of the same kind of work faster is not enough for an organization that is bringing AI agents onto its teams; every workflow should be reimagined, and changing how people work "is going to be a team sport." This was the biggest piece of advice on implementing human-agent teams from Jaime DeLanghe, Slack's Chief Product Officer, as reported in Anthropic's article "Turning conversation into knowledge: how Slack builds human-agent teams."